**New to Claude Tag: when do I save old conversations, and how do I tell which channel they came from?**

We're removing a finished project's Slack channel through Terraform, and a few of Claude's exchanges are worth keeping for the retrospective.

**Answer:** Export the transcripts that you must keep before you delete the channel's `anthropic_beta_claude_tag_slack_channel` resource block. The `terraform apply` that follows removes the channel from Claude Tag and deletes its sessions, memory and settings, with no way to undo it. The transcripts name the channel by its agent ID, so use that ID to match them to the channel. In the two-apply removal, the export comes after the apply that turns off deletion protection and before the one that destroys the resource. The Claude Tag API is a beta for Claude Enterprise organizations only.